Lena, a marketing writer, pastes a Google Doc link into her team's Slack channel and asks the assistant to tighten the copy. It answers that it can't reach the document, although the link opens fine in her browser.

Claude Tag, Claude working in Slack, can read a pasted link such as a Google Doc or a webpage through one of two routes. The first is that an admin allowed that site for the channel. The second applies to a file behind the person's own login: Claude can read it if that person has allowed Claude to use their connectors, meaning their own claude.ai connectors. When neither applies, Claude says it can't reach the link.

Lena can ask her admin to allow the site for the channel, or, because the doc sits behind her login, allow Claude to use her connectors.